**Decision guide: tool runner or hand-written loop in the Anthropic Java SDK**

When Claude asks for a tool, something in your application has to run it and return the output. The Java SDK offers two ways to organize that work.

*Choose the tool runner* when you have no need to control tool execution yourself. It executes your tools and sends their results back to Claude on your behalf.

*Write the loop yourself* when custom control over execution matters. With the beta Messages types (`BetaMessage`, `BetaToolUseBlock` and related classes), these duties become yours:

- **Repeating the request.** Tool results can lead Claude to ask for more tools. Keep calling `client.beta().messages().create(createParamsBuilder.build())` for as long as `response.stopReason().map(BetaStopReason.TOOL_USE::equals).orElse(false)` is true.
- **Dispatching.** Read `toolUseBlock.name()` to find which tool was requested, and reject names you do not recognize.
- **Parsing input.** For a tool class such as `GetWeather`, `toolUseBlock.input(GetWeather.class)` converts the JSON arguments to an instance. Check it for null before running its logic.
- **Keeping the conversation intact.** On every pass, `createParamsBuilder.addMessage(response)` records Claude's turn without edits, thinking blocks and all. After it comes one user message, added with `addUserMessageOfContentBlockParams(toolResults)`, in which each tool_use block has its own tool_result.

Here `createParamsBuilder` is the beta `MessageCreateParams.Builder` that accumulates the conversation, `response` is the latest `BetaMessage`, and `toolResults` is a `List<BetaContentBlockParam>` built from the tools' outputs.

A weather lookup that should simply run whenever Claude requests it suits the runner. An application that wants its own code to decide how each call is carried out suits the manual loop.